As a parameter of `client.messages.parse` in the Anthropic Python SDK, `output_format` supplies the schema for structured outputs, the Claude API feature under which the reply follows a JSON schema from the request. Its value is the Pydantic model class itself. In the call to `claude-opus-5-6` below, `APIResponse` is written by name, without parentheses.

```python
from pydantic import BaseModel

client = Anthropic()


class Metadata(BaseModel):
    request_id: str


class APIResponse(BaseModel):
    status: str
    metadata: Metadata


response = client.messages.parse(
    model="claude-opus-5-6",
    max_tokens=1024,
    output_format=APIResponse,
    messages=[
        {"role": "user", "content": "Write an API response: request req_2abc3def succeeded."}
    ],
)
```